**Nested attributes of `state.disabled.reason`**

On the `anthropic_telemetry_destination` resource of the Anthropic Terraform provider, `state.disabled.reason` contains four nested attributes, all read-only:

- `caller`
- `invalid_address`
- `redirect`
- `sustained_failure`

The resource describes an OpenTelemetry destination, meaning an OTLP/HTTP endpoint that receives a workspace's spans. Its `state.disabled.reason` attribute shows whether a caller or the API disabled that destination and, when the API was responsible, why. The schema reference lists no further fields inside any of the four.